Waiting for text fragments after requesting a thinking preview from Claude Managed Agents is pointless, because none will come. Of the two event types that support live previews (early events sent during generation), only `agent.message` is followed by `event_delta` events. The other type gets a lone `event_start`, enough to drive a "thinking" indicator in an interface. Thinking content is exposed neither in that start event nor in the final buffered event, which makes `agent.thinking` a marker of progress and not a carrier of content.